A student who arrives ten minutes late to an online cooking class sees empty tiles, although the chef's camera has been on since the start. The site's developer needs latecomers to see everyone.

In the Zoom Video SDK for Web, existing participants' videos do not auto-render when someone joins mid-session. The Zoom plugin's video-sdk/web skill, in Anthropic's knowledge-work-plugins repository, runs a function after joining that waits 500 ms, lists all users, and attaches video for each one whose `bVideoOn` is true, skipping the current user.

```javascript
const renderExistingVideos = async () => {
  await new Promise(resolve => setTimeout(resolve, 500));
  const users = client.getAllUser();
  const currentUserId = client.getCurrentUserInfo().userId;
  for (const user of users) {
    if (user.bVideoOn && user.userId !== currentUserId) {
      const element = await stream.attachVideo(user.userId, VideoQuality.Video_360P);
      document.getElementById(`video-${user.userId}`).appendChild(element);
    }
  }
};
```